Audience, purpose, tone and format are what Claude is told to settle before drafting an internal company message other than a 3P update, newsletter or FAQ. That means asking the user who the target audience is, understanding what the message is for, clarifying whether it should be formal, casual, urgent or informational, and confirming any specific formatting requirements. These four preliminary steps appear under the words "Before proceeding:" in `general-comms.md`, a guide in Anthropic's internal-comms skill in the GitHub repository anthropics/skills.